**The reminder loop as a state machine (Claude Python SDK)**

A Claude agent that chains tool calls can be watched with two integers. `quiet_steps` holds the current run of steps that showed the user nothing, and `reminders` holds how many nudges went out during the silence. A nudge is a turn-scoped system message (beta), and the aim is to send one only after several silent steps.

**Input.** Each response produces a flag, `spoke`. While matching on `block.type`, a `text` block with text or a `thinking` block with text (printed with an `[update]` prefix, and requested with `"display": "updates"`) sets it to `True`. A `tool_use` block contributes a tool result and never sets it.

**Exit.** If `response.stop_reason` differs from `"tool_use"`, the loop breaks before appending tool results or a reminder.

**Transitions.** Otherwise the tool results go in as a user message, and this code runs next:

```python
QUIET_LIMIT = 5
MAX_REMINDERS = 3

if spoke:
    quiet_steps = reminders = 0
else:
    quiet_steps += 1
if quiet_steps >= QUIET_LIMIT and reminders < MAX_REMINDERS:
    messages.append(
        {
            "role": "system",
            "content": REMINDER,
            "clear_at": "next_user_message",
        }
    )
    quiet_steps = 0
    reminders += 1
```

`REMINDER` is the string that asks Claude for a short status.

| Event | `quiet_steps` | `reminders` |
|---|---|---|
| Claude speaks | 0 | 0 |
| Silent step below the limit | +1 | unchanged |
| Fifth silent step, fewer than 3 sent | 0 | +1 |
| Silent step after 3 sent | +1 | stays 3 |

An agent that never speaks is therefore reminded after silent steps 5, 10 and 15, and not again. One step with visible output restores the full allowance of three.